**Q: I thought I'd configure Claude's SDK refusal middleware by putting my backup models in `fallbacks` on the request body. Is that where it reads them?**

A: No. The client-side refusal fallback middleware (beta) gets its models from its own fallback list, an option available in all seven SDKs that have the middleware. Setting the `fallbacks` parameter on a request that it handles raises an SDK error, and nothing is sent to the Claude API. The mix-up is understandable, because the list's entries have the same shape as a `fallbacks` entry. Move them off the request and into the middleware's list, where they're tried in order. The list has no default, and supplying an empty one turns the middleware off.